A mature integration between agents and an external system will cover a foundation, local-first environments and cloud-based agents, and Anthropic expects it to ship a separate path for each. For the foundation that path is the API. Local-first environments get a command-line interface (CLI), and cloud-based agents get the Model Context Protocol (MCP). Anthropic set out this view in "Building agents that reach production systems with MCP" on April 22, 2026.